**Q: Two things I'd like to confirm about Claude Code terminal sessions under our Enterprise Admin Console settings: do they send error reports, and does Anthropic see which sites Claude fetches?**

On error reports: a Claude Code session under your console settings sends none.

On fetched sites: Anthropic receives host names unless you opt out. For the WebFetch domain check, a session sends the host name of each page to `api.anthropic.com`. To stop that, turn on **Skip WebFetch domain check**.

One more flow belongs to the sign-in rather than to the session. The sign-in sends some usage metrics to `api.anthropic.com` and to Datadog even with **Block nonessential telemetry** on, because that setting is downloaded afterward.